A firewall administrator at a logistics firm has to write the outbound allowlist for an air-gapped segment that will run Claude Desktop on third-party (3P). She wants the shortest list that still lets sessions work.

With the offline installer deployed, two settings need handling first: automatic updates turned off (`disableAutoUpdates` set to `true`), and the model catalog either turned off (`modelCatalogEnabled` set to `false`) or mirrored internally through `modelCatalogUrl`. After that, the only egress the deployment needs to run sessions is the inference provider. In Claude Desktop 19.28495.1 or later, the diagnostic report then doesn't test `downloads.claude.ai`. Web Fetch in Code sessions is separate: it fails if it can't reach `api.anthropic.com`, unless `skipWebFetchPreflight` is `true`.